**Claude researched a rehab routine for my back and it looks thorough. That means I can skip the physio appointment, right?**

Keep the appointment and bring the routine with you. Claude researches exercise information from reputable sources, but that work does not replace medical advice. Before starting any routine Claude has put together, and especially one for injury recovery or pain management, show it to your doctor or physical therapist. They can confirm that the exercises suit your specific condition, suggest modifications based on their assessment of you, and warn you about movements to avoid. Use Claude's routine as the starting point for that conversation with your healthcare team.